**Q: Best way to get schema-checked JSON from the Claude SDK? I currently call `messages.create()`.**

The recommended route is `client.messages.parse()`. It automatically validates the response against your schema, so you don't have to write that step yourself.

You can also stay with `messages.create()`. In that case you request JSON outputs, the structured outputs feature that controls Claude's response format, by passing the schema in this shape:

```
output_config: {format: {...}}
```

When you call `messages.parse()` in the Python or TypeScript SDK, be aware of two behaviors. It raises an error on JSON that was cut short, and `parsed_output` is null when the response's `content` is empty.